**Authentication for Get Federation Issuer**

The Claude API's Get Federation Issuer endpoint, `GET /v1/organizations/federation_issuers/{federation_issuer_id}`, requires an OAuth access token that carries the `org:admin` scope. Admin API keys are not accepted for this call. The endpoint returns a federation issuer, meaning a registered external OIDC identity provider, so anyone who wants to read that record through this endpoint has to present the scoped OAuth token.